A data analyst, Imani, asks Claude in Slack to pull together a weekly summary. Instead of results, the thread shows: "Session failed to start: the session container never connected — please try again." She begins drafting a ticket asking her admin to check the channel's settings.

The ticket can wait. In Claude Tag, Claude's work runs in a session backed by a compute container, and this message means that container didn't come up in time. It is a session start error, so it appeared before any work began, and it is transient. Imani retries by mentioning `@Claude` in the same thread where the message appeared. If the retry works, the session starts and Claude begins the task she asked for.